**Q: Carta Healthcare sped up its clinical data processing with Claude. Didn't it have to give up a lot of accuracy to get there?**

Anthropic's figures indicate otherwise. According to Anthropic's case study summary, Carta Healthcare uses Claude to reduce clinical data processing time by 66% while achieving 99% accuracy, so the speed gain and the high accuracy are reported together. Andrew Crowder, Carta Healthcare's VP of Engineering, says on Anthropic's healthcare solutions page that implementing Anthropic models via Amazon Bedrock allowed rapid and secure deployment of the newest models for its clinical data abstraction work.